An open-source maintainer has an agent fix a narrow bug under automatic review. Round after round, the reviewer objects to variable names, to problems that were in the code before the change, and to improvements nobody requested.

He is using Outcomes in Claude Managed Agents (beta), in which a grader agent checks each writer turn against a rubric, and his rubric lacks a no-fire list. That is a list of things the grader should not raise. Without one, the grader thrashes on style nits, pre-existing issues and scope creep.

Two additions address it. First, the rubric should spell out what is out of bounds, for example naming style, defects that predate the change, and work beyond the bug. Second, it should tell the grader to self-check each finding before raising it. Since the rubric is the only lever on the grader, both instructions belong there.